When a licensed insurance agent needs a different limit, a different coverage, or corrected business details on an MGT small-business commercial insurance quote, the change can be requested directly in the conversation with Claude. Claude responds by validating the quote again and rating it again. This conversational editing is a feature of the MGT Quoting plugin in the Claude marketplace.